**Why the commercial-legal cold-start interview matters**

The cold-start interview of Anthropic's commercial-legal plugin (claude-for-legal repository) writes a plain-text configuration that every command in the plugin reads. The skill explains the consequence: a generic configuration gives generic output, with default playbook positions, a default escalation matrix and a default house style. Specific answers, such as the real LoL (limitation of liability) cap, real escalation thresholds and real one-thing deal-breaker, make outputs fit the team. Users are told that everything they answer can be changed later.